An identifier such as `sesrsc_01ABC...` is a session resource ID in Claude Managed Agents (beta), and deletes are made with it rather than with the file ID. You receive one when you add a file to a session after its creation. The Python method that does so is `client.beta.sessions.resources.add()`, part of the session resources API, where `file` is a prior Files API upload:

```python
resource = client.beta.sessions.resources.add(session.id, type="file", file_id=file.id)
print(resource.id)
```